A product brochure carries meaning in its words and in its visual content. The Claude API gained a feature for analyzing both within a document in late 2024. The new Claude Sonnet 3.5 had it first, on November 1, 2024, every Claude Sonnet 3.5 model had it on November 13, 2024, and the beta header was no longer needed from December 17, 2024. The feature is PDF support.